# Worked example: a pull request wakes an agent through MCP Events

MCP SEP-3415 (Events extension, created 2026-10-05, status Final, preserved as a record of the accepted design) traces one topology: an MCP server that wraps the GitHub API, a forward proxy that receives webhooks, a client SDK and an LLM agent.

**Subscribe.** The SDK sends `events/subscribe` with:

```
{name: "pull_request.opened", arguments: {repo: "acme/webapp"},
 delivery: {mode: "webhook", url: "https://proxy/.../hooks", secret: "whsec_..."}}
```

The server answers with `{id, refreshBefore, cursor, truncated}`.

**An event fires.** Someone opens a pull request, and GitHub notifies the MCP server. The server POSTs `{eventId, name, timestamp, data, cursor}` to the proxy with a Standard Webhooks signature. The proxy buffers events and serves them to the client over poll or push, and the SDK wakes the agent.

Two webhooks took part, and they have nothing to do with each other. The first, from GitHub to the server, is GitHub's native repository webhook, set up on the server side and outside the extension. The second, from the server to the proxy, is the MCP webhook that `events/subscribe` created.

**Keepalive.** The subscription lives under a TTL (time to live). Repeating `events/subscribe` with the same key renews it and returns a new `refreshBefore` along with `cursor` and `deliveryStatus`. If the client never refreshes, the stored key expires and the subscription is gone.

**The same event in other modes.** GitHub's delivery to the server does not change. With push, the opening call is `events/stream`, neither the proxy nor the keepalive exists, and the event reaches the SDK as one `notifications/events/event`. With poll, there is no subscribe call and no proxy: the SDK repeats `events/poll` with the subscription inline and reads the event from the response.